**PopHIVE plugin: how many tools, and what are they called?**

There are five. The PopHIVE Public Health Data plugin in the Claude marketplace provides these tools for working with PopHIVE's public health datasets from Yale School of Public Health:

- `filter_data`
- `compare_states`
- `time_series_analysis`
- `get_available_datasets`
- `search_health_data`

The marketplace listing gives the five tools by name only. The data that the plugin makes available through PopHIVE dashboards is near real-time and spans immunizations, respiratory diseases, chronic conditions, hospital capacity, injury/overdose rates and youth mental health trends.